**An effort slider in a chat UI**

*Product wants a slider so users can adjust effort whenever they like. I'd map it to the top-level effort setting on each Claude API request. Any catch?*

Yes, if those conversations rely on prompt caching. Top-level effort is a request setting, and changing it during a conversation can restart the cache, so a slider move may cost the next call its cache read. Map the slider to per-message effort instead. It is the append-only alternative: the top-level configuration stays the same from first turn to last, and you avoid the change that puts the cache at risk. Confirm the result from usage data after a few slider moves.